"The temporary credential is cancelled, so can I close the ticket?" asks the claude.ai administrator of a brewery whose batch-record server was just connected to Claude. The engineer says that one check remains.

For an MCP tunnel in Claude Enterprise, that credential is the setup token, which lets its holder add or revoke a certificate authority (CA) on the tunnel. An Owner (Owner or Primary Owner) revokes it under **Setup tokens** on the tunnel's page in claude.ai. Revoking the token doesn't remove a CA that the token added, so any such CA stays on the tunnel afterward.

To finish, the engineer prints the CA fingerprint of each install of the tunnel, and the Owner compares those fingerprints with **Certificates** on the tunnel's page. The revocation and the comparison are done once for each setup token. If no setup token was created for the tunnel, the steps are skipped.